The clinical-note-extract skill, found in the healthcare plugin of Anthropic's anthropics/healthcare repository, tells Claude to preserve a reviewer's accept/reject decisions when it is running inside a pipeline that captures them. These are the verdicts a clinical reviewer gives on each row of the skill's review table. The skill's reason is that those decisions are the gold labels for evaluating and improving the skill.